A wedding planner needs to tell her staff that the rehearsal has moved. She wants the new day to stand out strongly, a side remark to be lightly stressed, and the old day to appear crossed out. Slack's markup syntax, mrkdwn, has a form for each, and the slack-messaging skill in the partner-built Slack plugin (anthropics/knowledge-work-plugins repository) lists them: bold is `*text*` with single asterisks, italic is `_text_` with underscores, and strikethrough is `~text~` with tildes.

Her message could read:

```
The rehearsal is now on *Friday*, not ~Thursday~.
_Same venue as before._
```

The bold form is the one to watch. Standard Markdown uses double asterisks, `**bold**`, and the skill lists that as a mistake to avoid in Slack, where a single asterisk on each side is correct.